**Q: I'm on the free Claude plan and use Linux. Can I try Cowork, or is it Mac-only?**

Claude Cowork isn't Mac-only, but it does need a paid plan. It's available on Pro, Max, Ultra, Team, and Enterprise, and not on the free plan. Once you're on any of those five, you can use Cowork in Claude Desktop, which runs on macOS, Windows, and Linux (beta). To install the desktop app, or to update a copy you already have, go to claude.com/download. In your case the operating system is covered, and the missing piece is a paid plan.